**A profile ID that was swapped after logging**

If the value served for an Access Transparency event no longer reflects the optional data recorded when it was logged, verification against Anthropic's beta transparency log fails. Replacing the value has that effect, and so does deleting it or attaching one that was never there. It makes no difference which leaf, or stored entry, the log contains. The check holds on any verifier that rebuilds a leaf version (an entry schema) containing the field in question. An example of such an optional field is `user_profile_id`, defined in version `0x02`.